**Q:** Is the "fake result" problem limited to tool output? In my async tools app on the Claude Messages API, users often paste terminal output into the chat while a build is still going.

**A:** It reaches `user` messages too. Outside text can arrive there as a log that a user pastes or a message that your application relays. While a call is running (you sent a `tool_result` with `status: "running"` and owe the real result), Claude sometimes treats such text as that call's result, even though you send results only in `tool_result` blocks. A pasted "build succeeded" line could be taken as the outcome of the pending build. Don't rely on Claude's reading of such text to hold a risky step back. Have your code refuse the step until your own records show that the check passed.